Camille supports a consulting team whose answers from Claude sometimes cite weak pages. To find out what was actually searched for, she has been asking consultants for screenshots.

Claude Desktop on third-party (3P) already records this activity. Each search the model runs appears as a `tool_result` event in the task or Code session telemetry sent to the organization's OTLP collector, the server that receives the app's telemetry. That holds for every web search option, but the event type differs. Provider-side or gateway-side search produces a `WebSearch` event, while the built-in `websearch` server or a remote search server produces an MCP tool event.

To see the search words, Camille's administrator adds `toolDetails` to `otlpContentCapture`. That includes the tool input, which carries the query text. Long values are truncated, so a very long query may be incomplete.